**Checking an agent design before moving it to Amazon Bedrock**

Before porting an agent from the Claude API, check whether it depends on webhook notifications, session outcomes or GitHub repository resources. Check also for fast mode, dynamic workflows, dreams and credential vaults. A design that uses any of these seven features needs rework, because none of them is offered in the AWS-operated version of the product, Claude Managed Agents on Amazon Bedrock, which is currently in beta.